**Read-only configuration window on managed devices**

The in-app configuration window of Claude Desktop, opened with **Developer → Configure Third-Party Inference…**, should be read-only on a managed device. Checking this is part of verifying a deployment of Claude Desktop on third-party (3P), the standard app plus a managed configuration that activates third-party inference mode. There is one exception: if the profile deliberately sets only app-behavior keys, an editable window is expected.